**`allowedOrganizationUuids` in Claude Desktop's `claudeAiImport`**

`allowedOrganizationUuids` is a list of Claude.ai organization IDs that Claude Desktop v2.26454.0 (2026-10-06) added to the managed key `claudeAiImport`. When it is set, users can import history only by signing in to Claude.ai, and only from a listed organization. A sign-in to another organization or to a personal account is refused, and importing from a file or from earlier sessions on the computer is turned off. The list turns nothing on by itself and leaves `automatic3pImport` unaffected. Earlier releases ignore it, so it limits imports only on devices running v2.26454.0 or later.